**Refuse out-of-range desktop input instead of clamping it**

Suppose Claude sends a click outside the screenshot, a multi-minute `wait`, or a very large key `repeat` to your desktop driver. With the beta computer toolset in the Python and TypeScript SDKs, the SDK applies no cap to `duration`, `repeat` or `scroll_amount`, so your own code must decide. Moving the value into range is the wrong fix: a shifted point would click somewhere Claude didn't choose. Reject the call by throwing `ToolError` in TypeScript or raising it in Python. This sample picks 100 as its own ceiling.

```typescript
import { ToolError } from "@anthropic-ai/sdk/helpers/beta/toolsets";

function checkScroll(amount: number): void {
  if (amount > 100) {
    throw new ToolError(`scroll_amount ${amount} is over the limit of 100`);
  }
}
```